**`AnthropicGoogleCloud` builds its own endpoint**

`AnthropicGoogleCloud`, the beta Python client for Claude Models on Google Cloud (Anthropic managed), assembles the request endpoint from three inputs: the Google Cloud project ID, the Anthropic workspace ID and the location. The clients in the other SDK languages do the same. For that reason SDK code should never contain a hand-written endpoint for this platform. Supply the values and construct the client:

```python
from anthropic import AnthropicGoogleCloud

# Project and workspace ID come from the environment; location defaults to global
client = AnthropicGoogleCloud()
```